**The background didn't change after installing a shader mod**

You saved a Claude Code mod that draws an animated backdrop, started a local session in the Desktop app's Code tab by sending a message, and the background looks the same as before. Check whether a different mod also calls `$.theme.set`. If one does, disable it and open a fresh session. The conflict comes from the single-theme rule: each session holds one theme. Shader backdrops additionally depend on the Code tab running Claude Code v2.1.326 or later.